The values `2026-10-21` and `managed-agents-2026-04-01` appear in Anthropic's example call for changing a Claude Managed Agents session. The date goes in the `anthropic-version` header, which holds a string, and the beta name goes in `anthropic-beta`, which holds an array of beta values. A third header, `anthropic-workspace-id`, takes a string. All three are marked optional on the beta Claude API endpoint that makes these changes, Update Session (`POST /v1/sessions/{session_id}`).